Hiro maintains internal tools at a manufacturing company. Colleagues upload skills and plugins for Claude that other people wrote, and his workaround is to ask them to send him each one so that he can read it first. The queue keeps growing.

Custom roles on Claude Enterprise plans include a capability called Skill and plugin security scanning. It is the ability to run a scan on skills and plugins when they're uploaded, to catch possible security concerns. Someone who manages roles, such as an Owner, can grant it in Organization settings > Roles within the custom role that the uploaders hold. It is separate from Create skills, the capability for creating or uploading custom skills. As with other capabilities, it must be enabled at the organization level, and the custom role only affects members whose role is "Custom."